# Code review: a setup script that registers a server with the MCP Inspector CLI

The script under review tries to save a stdio server in the MCP Inspector's catalog (its file of named servers), then list the tools of a remote server from behind a proxy.

```bash
mcp-inspector --cli --config ./mcp.json node build/index.js -e API_KEY=secret \
  --method servers/add --server my-server

# TODO: find the Inspector's proxy flag
mcp-inspector --cli https://api.example.com/mcp --transport http --method tools/list
```

**Blocking: remove `--config`.** `servers/add`, like `servers/edit` and `servers/remove`, is refused when given a `--config` file. Writes go only to the writable catalog, selected by `--catalog`, `MCP_CATALOG_PATH` or the default. The other parts of the command are right: a target, an `-e` value, the method, and the entry name in `--server`.

**Check: the secret store.** The command supplies `-e API_KEY=secret`. If the Inspector runs with an in-memory secret store, the write is refused because the key would vanish when the process exits. A later `--rename` would be refused under the same condition.

**Delete the TODO.** No Inspector-specific flag is needed for a proxy. Connections to remote HTTP/SSE servers follow `HTTPS_PROXY` / `HTTP_PROXY` (uppercase or lowercase), with `NO_PROXY` exempting hosts. The proxy agent loads lazily, so machines that run the script with no proxy pay nothing for the support.

Suggested version:

```bash
mcp-inspector --cli node build/index.js -e API_KEY=secret --method servers/add --server my-server

export HTTPS_PROXY=http://proxy.example.com:8080
mcp-inspector --cli https://api.example.com/mcp --transport http --method tools/list
```